**Reference entry: Get Chat Project Usage in Anthropic's organization analytics API**

Anthropic's organization analytics API has an endpoint named Get Chat Project Usage. The Claude platform documentation lists it on the page titled "Apps", at `https://platform.claude.com/docs/en/api/organization/analytics/apps`.

The method and path are:

```
GET /v1/organizations/analytics/apps/chat/projects
```

Three properties describe what the endpoint returns.

The first is the unit of reporting. Activity is broken out per project, so the results describe each chat project on its own. The last two segments of the path, `chat/projects`, match that scope.

The second is the period. Get Chat Project Usage reports activity for a given day. The documented description reads: "Get per-project activity for a given day, with cursor-based pagination."

The third is delivery. Results use cursor-based pagination. Pagination means that a long result set is split into pages. In a cursor-based scheme, the client holds a marker, called a cursor, that identifies a position in the results, and it uses that marker to ask for the page that follows.

The HTTP method is `GET`, the method that clients use to retrieve data.